**Refusal fallback middleware: the one extra try without `speed`**

The refusal fallback middleware in the Claude SDK, which provides client-side fallback, has a recovery step for refused fast mode requests. An entry that omits `speed` retries at `"fast"`, and if that retry gets a 429 or 529 error, the middleware sends it one more time with `speed` removed. The step doesn't apply to an entry that sets `"fast"` explicitly, which remains fast only. On a model with no fast mode, the `"fast"` retry returns a 400 error instead.